# Building a refetch loop in Python that ignores two tempting shortcuts

This snippet uses the Python `requests` library to pull a full remote session transcript from the Compliance API. It needs a Claude Enterprise Compliance Access Key with `read:compliance_user_data`.

```python
import os, requests

BASE = "https://api.anthropic.com/v1/compliance/apps/sessions/remote"
HEADERS = {
    "x-api-key": os.environ["ANTHROPIC_COMPLIANCE_ACCESS_KEY"],
    "anthropic-version": "2026-10-21",
}

def fetch_transcript(session_id):
    messages, params = [], {"limit": 1000}
    while True:
        r = requests.get(f"{BASE}/{session_id}/messages",
                         headers=HEADERS, params=params)
        r.raise_for_status()
        body = r.json()
        messages += body["data"]
        if body["next_page"] is None:
            return messages
        params["page"] = body["next_page"]

def needs_refetch(session, last_updated_at):
    if session["product_surface"] == "claude_duet":
        return True
    return session["updated_at"] != last_updated_at
```

**Shortcut one: trusting `updated_at` everywhere.** Claude Duet sessions, returned in beta with `product_surface` `claude_duet`, can gain messages while that timestamp stays fixed, so `needs_refetch` returns `True` for them on each periodic run. Refetching will not fill in what Duet transcripts omit, which includes Claude's side of voice calls; memory, internal tools, and many other tools' inputs and results; helpline and election information banners; and Claude's earlier turns in a session moved from another product.

**Shortcut two: filtering or deduplicating Claude in Chrome data.** No field says that a remote session or a chat came from the Claude in Chrome browser extension, so an export takes all `cowork_remote` sessions and all chats. A chat can continue in a remote session, and either may hold content the other lacks, so both are stored.

Run the job on a regular schedule. Retention can remove conversations first, and message content is no longer returned after a user deletes a remote session or chat. A captured Claude in Chrome local session differs: it outlasts deletion of its conversation or of the scheduled shortcut (a saved prompt run on a schedule) that started it.